**Migration checklist: moving a thinking-enabled Claude API request to Claude Opus 5.6**

Code written for an older Claude model often enables thinking with a token budget, in the shape `thinking: {type: "enabled", budget_tokens: N}`. That shape remains correct for models older than the adaptive group. Work through these steps before pointing such a request at `claude-opus-5-6` in the Anthropic Python SDK.

1. **Find out which group the target model is in.** Fable and Mythos 5/5.1/5.2, Opus 4.6+ and Sonnet 4.6+ use `thinking: {type: "adaptive"}`. Claude Opus 5.6 belongs here.

2. **Delete `budget_tokens`.** Claude Opus 5.6 answers it with a 400 error. Claude Sonnet 5.6 and Claude Opus 5.5 do the same.

3. **Remove any branch that sends `disabled`.** These three models accept adaptive thinking and nothing else, so `disabled` also produces a 400.

4. **Don't treat a missing parameter as an off switch.** On Opus 5+ and Sonnet 5+, a request with no `thinking` parameter at all runs with adaptive thinking.

5. **Decide whether you show thinking to users.** The `display` field controls whether thinking text comes back. It defaults to omitted on Fable 5/5.1/5.2, Mythos 5/5.1/5.2, Opus 4.7+ and Sonnet 5+, which leaves the thinking text empty. A summary has to be requested explicitly.

A migrated request that shows thinking summaries looks like this:

```python
with client.messages.stream(
    model="claude-opus-5-6",
    max_tokens=64000,
    thinking={"type": "adaptive", "display": "summarized"},
    messages=[{"role": "user", "content": "Analyze this problem"}]
) as stream:
    for event in stream:
        if event.type == "content_block_delta" and event.delta.type == "thinking_delta":
            print(event.delta.thinking, end="", flush=True)
```